A smart home app gives the model a tool that accepts a block of text for a device's display, then compares that text with saved templates. After the move from Claude Haiku 3.5 to Claude Haiku 5.5, some comparisons fail even though the two strings look identical in the logs.

A trailing newline, meaning a line break at the end of the string, can cause this. Claude 4.5 and later models, including Claude Haiku 5.5, keep trailing newlines in tool call string parameters. Code migrated from Claude Haiku 3.5 or Claude Haiku 3 that matches those strings exactly must allow for them.

The developer can strip the final line breaks in application code before comparing, as in this Python function:

```python
def matches_template(text, template):
    return text.rstrip("\n") == template.rstrip("\n")
```

Here `text` is the string parameter taken from the tool call.